Pattern detection and process improvement both benefit from the trail that an escalated support issue leaves behind. Because that record has this value, everything about an escalation should be documented. The advice is the seventh and final best practice in the customer-escalation skill, which is part of the customer-support plugin in Anthropic's anthropics/knowledge-work-plugins repository on GitHub.